The organization that carries your customers' traffic is treated differently if your company offers Enterprise Frontier Safeguards (beta) to those customers. Whether you use Claude Platform, Claude Platform on AWS, or Claude Models on Google Cloud (Anthropic managed), that organization alone falls under a different set of rules for Access Transparency, which records when Anthropic personnel access the data it covers.